**Q: After compacting a chat with Claude, I want the user's most recent exchanges to survive verbatim. Is summarizing all or nothing?**

It isn't. On-demand compaction in the Messages API replaces earlier messages with a Claude-written summary when your application asks, and its keep-tail variant does what you describe. Keep-tail compaction summarizes the older turns and places the last few turns, word for word, after the summary.

Two related options may help. With background compaction, the compaction request runs while the conversation carries on with its full history, and the summary is swapped in when it arrives. If you use the SDK tool runner, which runs the tool-use loop for you, its compaction helper method sends the compaction request once the current turn and that turn's tool calls have finished.